**One tool, two ways to be invoked**

A tool behind an MCP App entry point can be reached in two ways: a person opens the app from Claude's Artifacts page, or Claude calls the tool during a conversation in which the connector is turned on. Because the second route stays available after a tool is marked as a global entry point, developers should write text that works for conversational use too. The field that carries this text is the tool's `description`.